**Manual tool loop plus `eager_input_streaming`: who validates?**

*No tool runner here. One TypeScript loop, one Python loop, and a script reading raw SSE.*

You do. Eager input streaming removes the Claude API's buffering and validation of tool input, and a hand-written loop has no helper checking it. In TypeScript, test the `tool_use` block's input against your schema:

```typescript
schema.safeParse(block.input)
```

In Python, use a pydantic model or explicit type checks. Treat a validation failure exactly as you would invalid JSON: skip the tool and return an error `tool_result` so Claude can retry.

The raw SSE (server-sent events) script, like a cURL client, has two steps. First run a strict `JSON.parse` on the accumulated `partial_json` fragments, then validate the resulting object against the tool's schema.